**The `scope` parameter in an MCP insufficient-scope challenge**

The `scope` parameter of a Model Context Protocol (MCP) server's `WWW-Authenticate` challenge with `error="insufficient_scope"` SHOULD list the scopes needed for the current operation, consistent with RFC 6750 Section 3.1. Under MCP authorization version 2026-07-28 for HTTP-based transports, the server is not required to repeat scopes the client was granted earlier. Accumulating scopes across operations falls to the client, which follows the scope-union requirement of the Step-Up Authorization Flow: combining its previously requested scopes with those in the current challenge.